**The integrated workbook approach**

An integrated workbook holds all of a program's planning documents in one framework that Claude builds in Excel, instead of in separate files. This keeps the documents consistent. The logic model aligns with the evaluation plan, resources match activities, and the SWOT analysis (strengths, weaknesses, opportunities, threats) drives strategic decisions. When one element is updated, related sections stay coherent.